**Limiting a Claude stream that stalls partway (PHP)**

When a streamed Claude API response begins on time and then goes quiet, the ordinary timeout in the PHP SDK does not end it. For `createStream()`, that timeout covers just the period before the response starts. A stall after that point needs its own limit, and code that handles the failure should expect an error from the HTTP client, because the SDK does not raise this one. The setting to add on the Guzzle client is `'read_timeout'`.

```php
// passed to createStream() as 'streamingTransporter' in requestOptions:
$http = new GuzzleHttp\Client([
    'timeout' => 5.0,
    'stream' => true,
    'read_timeout' => 20.0,
]);
```